If an application rewrites part of a conversation's history before its next Claude API request, its developer needs to know whether that edit is checked and what happens when the check fails. The answer isn't the same on every Claude model, and the code should be ready for both of the documented outcomes. This mechanism is the prefix check, part of preserved thinking. See `https://platform.claude.com/docs/en/build-with-claude/preserved-thinking/prefix-checks.md` for which edits are checked on which models.